**Q: I've already got connectors on my claude.ai account. Aren't those the same ones Claude uses in our Slack channel?**

They're two separate things. Claude Tag connectors are configured by an Owner or a Claude Tag admin, for all of Slack, one workspace, or one channel. The connectors on your own claude.ai account sit outside that configuration. Your personal ones are still usable in Slack, though: Claude Tag, available on Team and Enterprise plans, can use a member's personal connectors in a channel for that member's own requests, after the member allows it. To check what a channel offers, ask there: `@Claude what can you access from this channel?`